**Is there an AngelList plugin for Claude, and who is it meant for?**

Yes. The Claude marketplace lists an AngelList plugin at claude.com/marketplace/plugins/angellist, and its intended users are fund managers. The plugin is built on AngelList MCP, which the listing describes as putting a manager's entire fund "at the other end of a prompt." Its tagline is "Turn your fund into something you can talk to." In practice that means a manager asks Claude questions about the fund, and the plugin supplies tools for reading AngelList records such as capital calls, distributions, capital accounts and documents. The listing page has an "Add to Claude" button.